Not every Claude account can be deleted by the user alone on claude.ai or in the Claude mobile apps. If yours is an exception, you'll find it noted in your account settings. In that case, the way to get the account deleted is to contact Anthropic's support team. Keep in mind that a deleted account can't be recovered.